Mei's proxy adds credentials to her Agent SDK application's Claude API calls without trouble. She set `HTTP_PROXY` hoping the same proxy would add a GitHub token too, but the requests pass through unchanged.

The two variables give the proxy different views. `ANTHROPIC_BASE_URL` sends Claude API calls to the proxy in a form it can read and alter in plaintext:

```bash
export ANTHROPIC_BASE_URL="http://localhost:8080"
```

That setting covers only sampling requests to the Claude API. Traffic to other HTTPS services, such as GitHub, npm registries, and internal APIs, is often encrypted from end to end. Routing it with `HTTP_PROXY` gives the proxy an opaque TLS tunnel whose contents it cannot read, so it has no way to inject credentials.

For GitHub, Mei needs either a custom tool or MCP server that makes the authenticated call outside the agent's boundary, or a TLS-terminating proxy that decrypts and re-encrypts the traffic.